The `Content` field of a `BashCodeExecutionToolResultBlock` in the Anthropic Go SDK is a union, not a single fixed shape. With the block named `b`, code reads `b.Content.Type` before anything else. The nested `b.Content.Content` holds the files that Claude wrote during code execution, and every entry there has one `FileID`.

```go
case anthropic.BashCodeExecutionToolResultBlock:
    if b.Content.Type == "bash_code_execution_result" {
        for _, output := range b.Content.Content {
            fileIDs = append(fileIDs, output.FileID)
        }
    } else {
        fmt.Println("error:", b.Content.ErrorCode)
    }
```